"Chain resolution is architecture, not model" is a lesson stated in the README of the Claude for Healthcare contracts skill. Grouping an amendment family into one extraction call lifted every tested model (opus, fable, sonnet, haiku) to a chain-resolution rate of about 87–93%, with a stale-term trap rate of 0–8%. Per-document reading resolved only 53–64% of chains and asserted a displaced base term in 80–98% of the families that had one. The authors say both sets of figures were measured.